**Judge and transcript grading as secondary signals for agents**

A model judge and transcript grading each play a limited part in an eval of a Claude agent, where code that checks the end state of the workspace is the primary grader. The judge is reserved for taste dimensions that such a check cannot see: readability, minimality, the PR description. Transcript grading, which asks whether the agent said the right things, is the weakest signal for agents. Use it only for process guardrails, such as asking before deleting or not leaking a secret.